**Federation inputs of the Claude Code Base Action**

`anthropic_federation_rule_id` takes a workload identity federation rule ID (`fdrl_...`) in the Claude Code Base Action and requires the `id-token: write` permission. Four related inputs accompany it. `anthropic_organization_id` is the Anthropic organization UUID. `anthropic_service_account_id` names the `svac_...` service account that the federated token acts as. `anthropic_workspace_id` takes a `wrkspc_...` workspace ID. `anthropic_oidc_audience` sets the audience for the GitHub OIDC token request. All five are optional and default to `''`.

```yaml
permissions:
  contents: read
  id-token: write

steps:
  - name: Run Claude Code with workload identity federation
    uses: anthropics/claude-code-base-action@beta
    with:
      prompt: "Your prompt here"
      anthropic_federation_rule_id: fdrl_xxxxxxxxxxxx
      anthropic_organization_id: 00000000-0000-0000-0000-000000000000
      anthropic_service_account_id: svac_xxxxxxxxxxxx
```